Preparing a lunchtime talk for coworkers at a furniture retailer, a developer builds a slide that compares two designs for checking assembly manuals: one agent working alone, or one agent that directs many helpers. Her slide template has a HIPAA row, and she guesses that the two designs may need different entries.

Both designs run on Claude Managed Agents, which is in beta under the header `managed-agents-2026-04-01`. The second uses dynamic workflows, where the agent writes a workflow (a program that runs many agents and combines their results) and starts workflow runs to execute it. Managed Agents is not eligible for HIPAA, and that applies to all Managed Agents sub-features, dynamic workflows and workflow runs among them.

She writes "Not eligible" in both cells. Turning the `workflows` setting in the agent's `multiagent` block on or off leaves the entry the same.